**Which handlers can run at the start of a Claude Code session**

Automation at the beginning of a Claude Code session cannot use an HTTP endpoint, an LLM prompt or an agent verifier as its hook. A shell command or an MCP tool call is allowed on the per-session `SessionStart` event. The optional `Setup` event that precedes it is narrower still and permits shell commands alone. So the setting below is valid for `SessionStart` but not for `Setup`:

```json
"type": "mcp_tool"
```